**Version didn't pass, but there's no Resubmit button in the Anthropic directory portal. Now what?**

That means the submission wasn't rejected, since **Resubmit for review** only appears on rejected submissions. Fix the problem and push it to the tracked branch, which is the branch Anthropic's directory watches for new versions of your plugin. Then open the plugin's page in the developer portal at claude.ai/directory/manage and select **Check for new commits** to run the scan again.

Skipping that last click doesn't lose your fix. The directory will still find the new commit, but at its next scheduled check, so selecting **Check for new commits** is how you avoid the wait.